On the to-do list for a newsroom's editorial-calendar agent is a scheduled job that would wake up regularly, trade an expiring Notion access token for a new one and store the result. The developer would rather not maintain it.

Claude Managed Agents can take over the renewal. A vault is the credential store that Anthropic manages, and it offers two credential types for MCP (Model Context Protocol) servers: `mcp_oauth` and `static_bearer`. Tokens of type `mcp_oauth` are refreshed automatically through the standard OAuth 2.0 `refresh_token` grant. The developer stores the OAuth login as an `mcp_oauth` credential with its refresh token, keys it by the server's `mcp_server_url` and attaches the vault through `vault_ids` at session creation. The `access_token` and `refresh_token` values that are supplied are write-only, so API responses never return them.